**A pull-request reviewer occasionally gets no review**

Most runs of an automated pull-request reviewer on Claude Fable 5.1 return comments, yet an occasional run on unremarkable code ends with `stop_reason: "refusal"`. The likely explanation is a safety classifier that misjudged the request, which is called a false positive. The reviewer's hunt for security flaws is not forbidden, since finding vulnerabilities in source code is allowed. Mistaken blocks of this kind occur at a lower rate than they did with Claude Fable 5 when it launched, though they still happen.